A data engineer's nightly load crashes because several required columns in her spending table keep arriving empty. The data comes from the legacy Claude Enterprise cost report, `GET /v1/organizations/analytics/cost_report` (Claude Enterprise plan, `read:analytics` scope), where four fields are null unless that dimension is in `group_by[]`: `context_window` (`0-200k` or `200k-1M`), `inference_geo` (`global` or `us`), `speed` (`fast` or `standard`) and `model` (a name such as `claude-opus-5-5`, in the form the `models[]` filter accepts).

Grouping does not remove every null. `context_window` can be null on rows with no pricing tier, such as code execution. `inference_geo` can be null where the region is unset, the rows that `inference_geos[]=not_available` matches. `model` can be null for cost not tied to a model, such as code execution or some flat fees. Her columns should allow nulls. New integrations use `GET /v1/organizations/analytics/cost`.